**Q: I've heard you always need `"parentSettingsBehavior": "merge"` when using Claude Desktop on third-party. Our machines have had a Claude Code policy for a while and it's not set. Should I add it along with my new key?**

Leave it alone. The advice to set `"merge"` applies when you create a machine's first Claude Code managed settings (the administrator policy for Claude Code). If the machine had managed settings before your change, add the new key to them and keep `parentSettingsBehavior` exactly as it is, whether set or unset. That key governs how the Claude Code policy and the Claude Desktop policy combine, so changing it alters that combination on the machine.